Growers at a commercial greenhouse rely on a recurring digest of sensor readings. Lately none arrives, yet the developer looks through the run history and finds no error at all.

The digest is a scheduled deployment, which starts sessions on a schedule, on self-hosted Claude Managed Agents. When its runs show no error, two causes are worth checking.

First, were the servers busy or down around the scheduled times? Either condition leads to runs that start late or are skipped.

Second, does the server use the company's own authorization service? Schedules don't run on a server set up that way. If the greenhouse's server recently moved to its own authorization service, that change explains why sessions stopped starting without any failed run to inspect.